**Why a Claude Desktop preview server stays stopped on a busy port**

A preview server in the Code tab can remain stopped when its preferred port is taken and three conditions coincide. First, an `npm`, `yarn`, `pnpm`, or `bun` script launches it. Second, that script hardcodes the preferred port, or Claude is unable to inspect it. Third, `runtimeArgs`, the list of command arguments, doesn't pass the port. If any condition is missing, the server moves to the next free port. This is how Claude Desktop v2.37337.0 and later behave when an entry in `.claude/launch.json` leaves `autoPort` unset, which is the default.